**Showing a structured report while it is generated**

An interface that fills in a report field by field needs to know what each streamed piece may hold. Expect one key with its value per step. A lengthy summary string usually flows word by word once 200 bytes have passed, but on Claude Models on Google Cloud (Google managed) and Amazon Bedrock any long string can land whole. Lists of numbers or strings can also land whole, as can strings constrained by `pattern`, `format`, `const`, or `enum`. This is the streaming behavior of Claude's JSON outputs, the schema feature configured with `output_config.format`.